**A colleague insists that signing a BAA ends any chance of Enterprise Frontier Safeguards everywhere. True?**

That's only partly right, since the answer depends on the platform. A Business Associate Agreement (BAA) with Anthropic is what HIPAA readiness requires, and having one does rule out Enterprise Frontier Safeguards (EFS, in beta) on two other platforms. Claude Models on Google Cloud (Anthropic managed) is different: there, a BAA alone doesn't stop you from using EFS.

Other limits still hold on Google Cloud. An organization with HIPAA readiness turned on can't get EFS, the BAA doesn't cover EFS, and protected health information must stay out of EFS workspaces. If your company has both a BAA and Legacy Zero Data Retention, use EFS in a new organization.